**Q: Hi! I'm new to citations in the Claude API. I've been sending everything as raw text, but some of my documents come out awkwardly when they get broken into sentences. Do I have to rewrite them?**

No rewriting is needed. Send those documents as custom content documents instead of plain text documents. Plain text documents are chunked into sentences automatically, while custom content documents let you define the chunks yourself, which makes them the choice for material that doesn't work well with sentence chunking.

To switch, change the document block's `source` from `"type": "text"` to `"type": "content"` and supply your chunks as a list of text blocks, keeping `"citations": {"enabled": True}` (Python syntax). Documents that split cleanly into sentences can stay as plain text.